**`alwaysLoad: true` on an MCP server**

Setting `alwaysLoad` to `true` in an MCP server's configuration exempts that server from Claude Code's tool search, which by default defers MCP tools and discovers them on demand. The server's tools load into context regardless of the `ENABLE_TOOL_SEARCH` setting, so Claude sees them without a search step. One exception exists on v2.1.285 or later: a tool whose author set `"anthropic/alwaysLoad": false` in its `_meta` stays deferred when the server comes from `--mcp-config`, an Agent SDK application, or a plugin.